A startup CTO preparing a launch worries about two things: whether her team is testing its AI feature well, and what happens if far more users arrive than planned. Graphite, which builds an AI code reviewer on Claude, met both concerns, according to Anthropic's case study. Anthropic's team advised Graphite on evaluation frameworks and implementation strategies through a dedicated Slack channel. When Graphite's October 2024 launch drew unexpected demand, Anthropic quickly helped scale Graphite's rate limits, the caps on how much a customer can call the model, to meet customer needs. Co-founder Tomas Reimers said the support was “incredibly helpful just for getting advice on how we should structure our evals and our code in general.”